A managing director reviewing a junior's draft finds eleven bullet points on why someone should buy the client's company, most of them about growth. She wants a shorter and more balanced list.

The teaser skill in the Investment Banking plugin of Anthropic's anthropics/financial-services repository calls for 4-6 bullets under Investment Highlights in a teaser, the anonymous one-page summary for a sell-side M&A process. It names six topics for them: market leadership or positioning; revenue quality, meaning recurring percentage, retention and diversification; growth profile and trajectory; margin profile and expansion opportunity; management team strength; and strategic value or synergy potential. Following that list, the junior would fold the growth points into one bullet and use the remaining space for topics such as revenue quality, margins and management.